**Q: Org-level input token limit on the Claude API: do cache reads count against it?**

Usually not, on current models. The Claude API's beta workspace rate limits reference says that on current models an organization's input-token limit usually has the type `input_tokens_per_minute_cache_aware`, and that type does not count cache reads, meaning input tokens read from the cache.

Both qualifiers matter: the statement covers current models, and it says "usually", so it is not a guarantee for every case. A second limiter type, `input_tokens_per_minute`, counts every input token with cache reads included, and a workspace limit can have either of the two types.